**How do I tell Anthropic about the KMS key we made for EFS?**

*I've created the key in Google Cloud and granted access to the key service. We use Python. What's the call, and what should I keep from the result?*

Register it as an external key through the Admin API. For Enterprise Frontier Safeguards (EFS, in beta) on Claude models on Google Cloud, the Python SDK call uses provider type `gcp` and the key's full resource name:

```python
client = anthropic.Anthropic()

external_key = client.organization.external_keys.create(
    display_name="efs-google-cloud-us",
    provider_config={
        "type": "gcp",
        "key_name": "projects/KEY_PROJECT_ID/locations/LOCATION/keyRings/KEY_RING/cryptoKeys/KEY",
    },
)

print(external_key.id)
```

Keep the `id`, which begins with `ekey_`; you supply it when saving your buckets and keys. Sign in first with `ant auth login --profile admin --admin` and export the token as `ANTHROPIC_AUTH_TOKEN`, since a Console Admin API key can't save keys.